A two-person team is starting a Windows video tool for a chain of tutoring centers. Marcus has an afternoon to pick a rendering method and no strong reason to favor one.

The Windows Video SDK guidance in the Zoom plugin, a partner-built plugin in Anthropic's knowledge-work-plugins repository, gives a default: use the Canvas API unless the app needs frame-level access. The Canvas API is the path where the Zoom Video SDK draws video straight into the app's window. The alternative, the Raw Data Pipe, hands the app YUV420 frames that it must convert and draw.

Marcus therefore has one question to settle, which is whether his code must touch individual frames. Tutors and students only need to see each other, so Canvas fits. A need for effects or AI processing would count as frame-level access.